**We have both a Kubernetes cluster and a fleet of plain VMs. How should we decide which way to launch a sandbox for every Claude Managed Agents session?**

There are three setups for self-hosted Managed Agents (beta), and they differ in who claims work and where the sandbox starts.

- **Helm chart:** Anthropic's dispatcher claims the work and starts one pod per session on your Kubernetes cluster. Those pods don't support custom tools.
- **Spawn script:** The `ant` CLI claims the work, then calls a script that you write. The script can launch a sandbox on any platform, which suits your VMs.
- **SDK poller:** Your own code does both jobs, claiming the work and launching the sandbox.

If your agents depend on custom tools, the chart is ruled out. Otherwise it's the ready-made choice for the cluster.